Before a sales team at a medical supplies distributor adds a new tool to Claude, the company's IT administrator wants to know what comes with it and which outside address it reaches. The team has asked for something that searches European procurement data and manages their tender pipeline, the set of contract bids they are working on.

The tool in question is Cobrief, a plugin in the Claude marketplace, and its listing answers him under the heading "What's included". One item appears there: a connector, the component that links to an outside service. The connector carries the same name as the plugin, Cobrief, and it connects to `mcp.cobrief.com`. The administrator can note that hostname in his records, and the team can then use the "Add to Claude" link on the Cobrief listing.